Everyone on the team installed the new deployment plugin without trouble except Ravi, who hasn't updated his tools in months. His attempt in Claude Code stops with:

```text
This plugin uses a source type your Claude Code version does not support
```

The message also says `Update Claude Code and try again.` Ravi suspects a typo and keeps retyping the plugin name.

The cause lies in how the plugin is fetched. A marketplace is the catalog Claude Code installs plugins from, and the plugin's entry there uses a source type, such as `github`, `npm` or `archive`, that determines where its files come from. This entry uses a type that Ravi's version of Claude Code can't fetch. He updates Claude Code and retries the install:

```text
/plugin install <name>@<marketplace>
```